`401 authentication_error` is the one response that Workload Identity Federation (WIF) on Claude Platform gives when it denies an assertion, the JWT submitted to `POST /v1/oauth/token`. The message always reads `Authentication failed`. An expired token, a mismatched issuer and an unmet claim are indistinguishable in the response. Anthropic keeps the error opaque on purpose, because a response that revealed which check failed would let a caller probe how a federation rule is configured.